# Troubleshooting: paying for tools and text you never see on Claude Sonnet 5

## Symptom 1: cost rose after adding tools the agent never calls

**Cause.** Loaded tool definitions cost money whether or not they are used, even with prompt caching on. On August 19, 2026, Anthropic ran a 20-issue triage job on Claude Sonnet 5 with caching, giving the agent its own two tools plus definitions from public MCP servers. With all definitions loaded, a run cost $0.55 at 7 tools and $1.02 at 502.

**Fix.** Mark the added definitions `defer_loading`, which places them behind tool search, and keep the agent's own tools loaded. Configured this way, the run cost $0.55 to $0.56 at all six catalog sizes (7, 17, 52, 102, 252 and 502 tools), a 45% saving at the largest. Accuracy stayed between 15 and 18 correct issues out of 20 in every run, with tool search or without it.

**Limit.** The two always-loaded tools handled every call. No run used a catalog tool or the tool search tool, so the test priced only the carrying of unused definitions. If your agent needs deferred tools, measure that path on your own tasks.

## Symptom 2: output token counts exceed the length of the final answers

**Cause.** Thinking tokens count as output tokens. Omitting a thinking setting leaves the model at its default, and for Claude Sonnet 5 that default still produced thinking: in Anthropic's August 2026 answer-format test on the same triage job, about half of the responses included it.

**Fix.** Estimate output cost from the token counts the responses report, not from the length of the final answer text.